**One Java clause for everything the API reports**

The Claude API can report an error to a streaming Java client in two ways: as an HTTP error response or as an error event sent inside the stream. An application that logs both identically needs just one `catch`, on `AnthropicServiceException`. An application interested only in the in-stream events uses the narrower `SseException`, which leaves error responses uncaught.

```java
import com.anthropic.errors.AnthropicServiceException;

try {
    // stream from the Claude API
} catch (AnthropicServiceException e) {
    // error response or stream error event
}
```